A repository that holds more than 64 skill directories in `.claude/skills/` loses the extras silently in the Claude Managed Agents beta: the agent isn't told about them at session start, and nothing reports an error. Teams with many skills should therefore limit the ones that sessions depend on and make sure they come early. The cause is the cap of the repository skill scanner, which handles GitHub repositories mounted on Anthropic-hosted (`anthropic_cloud`) environments and announces only the first 64.